REVIEW.md in the anthropics/anthropic-sdk-python repository includes a rule about code comments among the issues reviewers report as Important. Its wording is: "A comment that restates the code, or that runs past three lines on a symbol that is not public". The three-line limit applies to symbols that are not public, while the ban on restating the code carries no such condition.